**Developer's log: prototyping a recipe assistant on Claude Opus 5**

*Morning.* My starting point is playground in the Claude Console, which is what Workbench turned into on August 18, 2026. Since each run displays the full SDK request next to the API response, I can see exactly what my code has to send. The web search template suits ingredient lookups, and a code execution template is there too. Every Messages API parameter is supported.

*Late morning.* I chose `claude-opus-5`, released on July 24, 2026, as a step-change improvement over Claude Opus 4.8. Its 1M token context window is both default and maximum, and output can reach 128k tokens. Effort is its main steering control, with five levels: `low`, `medium`, `high`, `xhigh` and `max`. Because `max` is for capability-critical work, I will begin lower for recipe scaling.

*Afternoon.* My first bug came from a snippet written for Claude Opus 4.8, which paired effort `xhigh` with this setting:

```json
{"thinking": {"type": "disabled"}}
```

Claude Opus 5 returned a 400 error. The model has thinking on by default and permits disabling it only at `low`, `medium` or `high`, a breaking change announced at launch. Removing the setting keeps `xhigh` usable; lowering effort to `high` keeps thinking off.

*Evening.* The shopping-list tool should appear only after the cook picks a recipe. Mid-conversation tool changes fit that design: tools can be added or removed between turns while the prompt cache is preserved. The feature entered beta on July 24, 2026, for Claude Opus 5, Claude Opus 4.8, Claude Fable 5 and Claude Mythos 5, and my requests must include the `mid-conversation-tool-changes-2026-07-01` beta header.